`COLUMNS` and `LINES` are environment variables that Claude Code passes to a status line script, the shell script whose output fills the bar at the bottom of the interface. `COLUMNS` holds the terminal width and `LINES` holds the height, and Claude Code updates both each time it runs the script. Calls that ask the terminal directly, such as `stty size`, can fail because the script isn't connected to the terminal.

```bash
width=$COLUMNS
height=$LINES
```